**Where is the new version number after an agent update?**

*Go SDK, Managed Agents. Updated my agent. How do I get the version it produced?*

Read it from the return value. `client.Beta.Agents.Update`, the Go call that updates a Claude Managed Agents (beta) agent, returns two things: the updated agent and an error. Check the error, then take the `Version` field of the returned agent. It is an integer, so `%d` prints it:

```go
updatedAgent, err := client.Beta.Agents.Update(ctx, agent.ID, anthropic.BetaAgentUpdateParams{
    Version: anthropic.Int(agent.Version),
    System:  anthropic.String("You are a helpful coding agent. Always write tests."),
})
if err != nil {
    panic(err)
}
fmt.Printf("New version: %d\n", updatedAgent.Version)
```

Note the two variables: `agent.Version` is the version you passed in, while `updatedAgent.Version` is the new one created by the change.